**Will the Slack messages disappear too?**

No message is lost in Slack, and the Slack channel itself is neither archived, altered, nor deleted. What goes away is on Claude's side, including the settings, sessions, and memory that Claude Tag stored for the channel. The action with this one-sided effect is called removing a channel from Claude Tag. Claude Enterprise organizations, and only those, can perform it through the beta Claude Tag API.